A piano teacher's repertoire app stores the text of every composer biography that its assistant reads. When a streamed answer opens several pages, the developer pairs requests with results by counting them, which feels fragile.

The web fetch tool's streamed Messages API events carry an explicit link. Each `web_fetch_tool_result` block has a `tool_use_id` equal to the `id` of the `server_tool_use` block that requested the fetch, here `srvtoolu_xyz789`:

```sse
event: content_block_start
data: {"type": "content_block_start", "index": 2, "content_block": {"type": "web_fetch_tool_result", "tool_use_id": "srvtoolu_xyz789", "content": {"type": "web_fetch_result", "url": "https://example.com/article", "content": {"type": "document", "source": {"type": "text", "media_type": "text/plain", "data": "Article content..."}}}}}
```

The block's `content` is a `web_fetch_result` object with the fetched `url` and a nested `document`. For a text page, the text sits at `content_block.content.content.source.data`. The app can key its records on `tool_use_id` and drop the counter.